Dmitri sells handmade ceramics and has Claude updating his shop listings in the built-in browser in Claude Cowork. The shop site asks for a sign-in number, and Dmitri prefers to key such numbers in with his own hands. He wonders whether he still has that choice.

He does. Claude can find a two-step verification code in a connected app, like his email, but Claude can see the codes it finds. For that reason, Anthropic's December 18, 2026 changelog says a user can type a code themselves whenever they would rather. The verification code card shows the found code with three buttons: Dismiss, Type it instead, and Fill in. Dmitri would pick Type it instead to enter the code himself, or Fill in to give Claude his OK.